Live sharing lets a Claude artifact run connector calls with one member's access while other people are viewing it. The calls in question are the ones that member approved, the organization's sharing settings determine what is allowed, and results can be saved in the artifact. When a member switches this on for one of their connectors, the Compliance API's GET `/v1/compliance/activities` endpoint lists an activity of type `claude_artifact_connector_share_created`.